Marta, a residential electrician, receives dozens of messages from people she has never met. Some are homeowners with flickering lights, and many are companies selling her software. She wants to see the first group and be spared the second.

The inbox-manager skill in Anthropic's Small Business plugin tells them apart by what the message describes. A real inquiry describes the sender's own problem and asks whether the owner can help. A sales pitch describes the sender's product. Pitches are handled and never surfaced to the owner, while inquiries go to the `speed-to-lead` skill for qualification and a drafted reply.

When a message is genuinely ambiguous, the skill treats it as an inquiry. Its reasoning is that one wasted qualification costs far less than one missed customer, so an unclear email to Marta is qualified instead of being set aside as a pitch.